**Can I send a teammate one link that takes them to installing a Claude Code plugin in VS Code?**

Yes. The Claude Code VS Code extension has an `install-plugin` URL for this purpose:

```text
vscode://anthropic.claude-code/install-plugin
```

Add a `plugin` query parameter with the plugin's name as its marketplace lists it. Add a `marketplace` parameter with the marketplace's source if the plugin isn't in Anthropic's official marketplace, which is the default. A complete link looks like this:

```text
vscode://anthropic.claude-code/install-plugin?plugin=code-review&marketplace=anthropics/claude-plugins-official
```

Your teammate opens the link and lands in the extension's plugins dialog for that specific plugin. They still have to pick a scope before anything installs.